**I was about to paste my Anthropic API key into a curl call for Bedrock Managed Agents events. Where does it go?**

The documented curl example for Send Events on Amazon Bedrock (beta, `POST /anthropic/v1/sessions/{session_id}/events`) doesn't use one. It authenticates with AWS Signature Version 4, AWS's request-signing scheme, through three curl options:

```bash
    --aws-sigv4 "aws:amz:$AWS_REGION:bedrock" \
    --user "$AWS_ACCESS_KEY_ID:$AWS_SECRET_ACCESS_KEY" \
    -H "x-amz-security-token: $AWS_SESSION_TOKEN" \
```

The `--aws-sigv4` value names your region and ends in `bedrock`. The `--user` option takes the AWS access key ID and secret access key joined by a colon, and the AWS session token travels in the `x-amz-security-token` header. Add these lines to a request aimed at `https://bedrock.$AWS_REGION.amazonaws.com/anthropic/v1/sessions/$SESSION_ID/events`.